**The install name on a host that already runs a tunnel stack**

The install name is the name used in place of `mcp-tunnel` in the steps and commands for one install of a Claude Enterprise MCP tunnel. It matters when you add a Docker Compose host that already runs a tunnel stack from a directory called `mcp-tunnel`. Choose another install name in that case. Using `mcp-tunnel` a second time replaces the containers of the existing stack, and it can overwrite that stack's files.